**When editing a Claude Tag Bundle credential requires the secret**

Two kinds of edit to a Claude Tag Bundle credential need the secret in the request: one that makes the credential match requests it previously did not, and one that alters a setting in `auth`. An edit is all or nothing, since a single refused field means nothing gets stored. Omitted fields and the identifier stay the same. Where `read_only` is true, claude.ai is the place to make the change. The beta organization API endpoint is Update Bundle Credential:

```
POST /v1/organizations/claude_tag/bundles/{bundle_id}/credentials/{credential_id}
```